Dev has been asked to roll out Claude Desktop on third-party (3P), the mode that sends inference through the company's own provider, at an architecture practice. He wants staff to sign in with company accounts and wants different rules for designers and accountants.

The web-based admin console is where 3P is administered, and MDM (mobile device management) or a bootstrap server can also configure it. With the Enterprise Admin Console, Dev opens **Organization settings** on claude.ai. There he can add users and groups, connect single sign-on and SCIM, assign administrator roles, and set permission policies per group, which covers his two departments.

If he configures the deployment through MDM or a bootstrap server instead, access is managed through those channels.